"Claude Security: Putting Claude to Work for Defenders" is an on-demand webinar from Anthropic about Claude Security, its product for scanning codebases and generating patches. It features a demo that walks from a first scan to a validated finding to a targeted patch worked through in Claude Code. A Q&A follows with the team that built the product, and Anthropic invited questions on deployment, integration, and roadmap.